**`inference_geo` must be restated in a `model` override**

`inference_geo` is an optional key of an agent's `model` object in Claude Managed Agents (beta, `anthropic-beta: managed-agents-2026-04-01`), and setting it pins the agent to that value. A session created with `agent_with_overrides` applies the `inference_geo` found inside its `model` override. When the override omits the key, the agent's pin is cleared for that session.

```json
{
  "agent": {
    "type": "agent_with_overrides",
    "id": "agent_abc123",
    "model": { "id": "claude-opus-5-6", "inference_geo": "<agent's value>" }
  },
  "environment_id": "env_abc123"
}
```

The placeholder stands for the value the agent is pinned to.